**Worked example: a developer's Windows profile after srt's profile grant**

A developer installs Anthropic Sandbox Runtime (srt) on Windows (alpha), and the install applies the profile grant: read and execute access for the sandbox group, never write, on listed profile directories. Here is how several paths fare.

**Rust.** `.rustup` and `.cargo` are listed, so the toolchains and cargo's shims, registry and config are readable. `credentials` and `credentials.toml` stay denied. Since an excluded path could lie beneath `.cargo`, it is not granted whole; it can be listed and passed through, and its children are granted individually.

**Go and NuGet.** `go` and `.nuget` are listed too. A listed directory with no possible exclusion beneath it receives a single inheriting entry, so whatever a tool installs there afterwards is readable at once.

**Node.** `Programs\nodejs` is an application directory directly under `%LOCALAPPDATA%\Programs`, where an embedded browser profile might be kept, so it is granted child by child.

**Configuration.** `.gitconfig`, `.npmrc`, `.config\git`, `.config\pip` and `.m2` are readable. The remainder of `.config` is not, and credential stores under `.config` and `.gradle` stay denied.

**A recreated secret.** The developer deletes `credentials.toml` and cargo's directory gets a new one. It does not become readable, because no path matched by the exclusion list sits under a directory granted whole.

**A nested browser folder.** `Programs\Vendor\App\EBWebView` lies deeper than the embedded browser rules reach. It is readable if `Programs\Vendor\App` is granted whole.

**A custom location.** A tool lives in `tools\cargo`, which the list does not name. The developer adds it for every session:

```
srt-win profile grant --include tools\cargo
```

The path is recorded under `extraInclusions` and stays on later runs unless `--replace-includes` supplies a new complete list.